`skills.authoring` and `thumbs` are two slugs accepted by `disabled_features`, the Claude Office add-in key that lists features locked for users. With `skills.authoring` listed, users cannot create, edit or upload skills: the create/update tools, `/skillify`, `.skill` upload and drag-drop, and the skill editing UI are all blocked. Running skills that an admin provisioned is unaffected. With `thumbs` listed, response feedback is blocked, meaning thumbs up and down and the follow-up prompt.

```bash
disabled_features='skills.authoring'
```